**Q: What tools does the Noteplan MCP server expose? I need the exact names.**

The Noteplan MCP server, listed in the Claude marketplace for interacting with the NotePlan app on macOS, provides twelve tools. In the order of its listing, they are:

```
noteplan_get_notes
noteplan_manage_note
noteplan_edit_content
noteplan_paragraphs
noteplan_search
noteplan_folders
noteplan_filters
noteplan_eventkit
noteplan_memory
noteplan_ui
noteplan_plugins
noteplan_themes
```

Every name starts with the prefix `noteplan_`. Watch the singular and plural forms when typing them: it is `noteplan_get_notes` with an "s" but `noteplan_manage_note` without one. The listing describes the server as a whole as handling notes, tasks, calendar events, reminders, search, plugins, themes, templates, folders, spaces and tags.